After a reorganization at a logistics company, the "Dispatch" team became "Fleet Operations." Olumide, the systems engineer, wants the team's label in Claude Enterprise to match the new org chart.

In the Claude API's beta organization endpoints, renaming an RBAC Group uses a POST to the group's own path:

```
POST /v1/organizations/rbac_groups/{rbac_group_id}
```

This endpoint updates the group's name. Before running it, Olumide has to check where the group came from. If an identity provider provisioned it, its source type is `"scim"`, and such groups cannot be modified via the API, so this call will not rename it. A group created through the API has source type `"direct"` instead, and the identity-provider restriction does not cover it.